**How do I keep my temperature A/B test alive on anthropic 1.x?**

We compare temperatures on Claude Sonnet 4.6, and the `anthropic` Python SDK 1.x refuses the argument. Is there any way around it?

**Answer:** Put the value in `extra_body`, a dict the SDK merges into the request JSON as-is:

```python
client.messages.create(..., model="claude-sonnet-4-6", extra_body={"temperature": 0.2})
```

Three conditions must all hold. The code sends API version `2023-06-01`, the pinned model accepts the parameter, and the code really depends on the setting. An A/B test on temperature qualifies, as does a documented determinism requirement, and Sonnet 4.6 accepts the parameter on that version. When any condition fails, delete the setting; on `2026-10-21` the API rejects it for every model.